The bookmark that Aisha saved for the pricing deck opens a file two versions old. Her sales team recreates the deck every quarter, so her workaround has been to message three colleagues and trust whichever link looks newest.

Claude Tag, Claude addressed as `@Claude` in Slack, fits the case of a document that gets recreated regularly while saved links go stale. Aisha asks for the current one in her team's channel:

```text
@Claude find the latest pricing deck and post where it lives.
```

Claude searches the connected docs, posts progress in that thread, and answers there with the source, so she can open the file. The search requires the channel to have a "Knowledge and docs" connection, such as Google Drive, Notion or Confluence, for the tool where the deck is kept.